An OKX account holder who wants to check balances, positions, earn holdings, transaction history and fees from Claude can do so through a connector that uses OAuth to reach the portfolio. The connection only reads data from the exchange. It is part of the OKX-Global-ATK-Simple plugin, found in the Claude marketplace.